Guild names in a multiplayer game must not begin with "admin." The developer copied a regular expression from the game's signup form, which peeks ahead with `(?!admin)`, into the input schema of the guild-creation tool that Claude calls. The tool uses strict mode (`strict: true`), and the Claude API now returns an error that starts like this, where the dots stand for text that varies:

```text
Invalid regex in pattern field: ...
```

This error appears when a strict tool's `pattern` contains a lookahead, a lookbehind, or a syntax error. The construct `(?!admin)` is a lookahead. The fix is to remove any lookahead or lookbehind and to correct any syntax errors in the expression. The game can keep a plain pattern for allowed characters and reject reserved prefixes in its own handler.